During testing, Claude changed an appointment slot at an optician's practice, even though the developer had requested permission only to view the calendar when setting up signed-token login.

The explanation lies in how Claude Tag handles `scope` on an `oauth2_jwt_bearer` credential. Claude Tag signs a JSON Web Token (JWT), puts the optional `scope` value in it as a claim, and exchanges the JWT for an access token. The JWT is the only place where `scope` travels. A service that doesn't read the claim there can issue an access token with broader access than requested, or with narrower access.

Check whether the calendar service honors `scope` inside the JWT, and test what the resulting token can really do. Limit the secret at the service as well. These credentials are managed through the Claude Tag API, which is in beta and limited to Claude Enterprise organizations.